# Design note: measuring Claude Code hooks used as approval gates

## Context

In Claude Code, a hook can run before Claude acts and allow, ask about, or block the action. Used as an approval gate, it holds back something like a production release until the required approval exists. This note covers how to tell whether such gates are working.

## Indicators

Two measures apply, one early and one late.

- **Leading:** the time spent waiting on each approval gate.
- **Lagging:** the gate violations that reach production, compared before and after the hooks were introduced. The incident tracker supplies this figure.

## Data for the leading indicator

Claude Code can export OpenTelemetry events, and doing so requires `CLAUDE_CODE_ENABLE_TELEMETRY` and `OTEL_LOGS_EXPORTER`. With export running, a permission decision event carries a timestamp, an allow or block verdict, and an indication of whether a hook made the decision.

## Known gap

Builds released before mid-November 2026 write no such event when a managed hook, meaning one defined in the admin-owned managed settings, refuses a direct tool call. Version 2.1.309 is among those builds.

## Interaction with the version floor

The managed key `requiredMinimumVersion` makes Claude Code refuse to start on a version below the given value:

```json
{ "requiredMinimumVersion": "2.1.309" }
```

Its purpose is to keep out older builds that are missing some managed settings or that enforce them less completely. The key arrived in a build from early June 2026, and it works only there and on later builds. A floor of 2.1.309 still admits builds that have the telemetry gap, so under that floor the exported events can omit refusals of direct tool calls by a managed release gate. The lagging indicator comes from the incident tracker instead of from these events.